A furniture shop's room-design assistant finishes a conversation, the customer closes the tab, and the developer assumes the exchange is gone. Weeks later she finds that the transcript still exists and suspects a bug.

Nothing is broken. The assistant runs on Claude Managed Agents (beta), where a session is a stateful resource, and its transcript persists until you delete it. A customer leaving the page does not count as a deletion. If the shop wants finished design conversations cleared out, its application has to delete them.

The platform's data handling status matches this design. Managed Agents is not eligible for zero data retention (ZDR), with one exception: self-hosted Managed Agents under Legacy ZDR. Outside that exception, the developer should plan on transcripts remaining until her code removes them.